A developer who wants to stay in the editor while vetting open-source code may need to judge a component on its security, licensing and quality metrics, find out which version is secure, or check whether a project's dependencies carry known vulnerabilities. Those jobs are the ones that the Claude marketplace listing assigns to Sonatype Guide, a plugin for Claude Code.